`claude-sonnet-4-5` was retired on the Claude API on November 30, 2026, together with its dated form `claude-sonnet-4-5-20250929`. Both refer to Claude Sonnet 4.5, and from that day every Claude API request to the model returned an error. `claude-opus-4-5` and its dated form `claude-opus-4-5-20251101` were at an earlier stage of the lifecycle. They identify Claude Opus 4.5, which was deprecated on November 23, 2026, with its retirement on the Claude API set for January 22, 2027.